**`tunnel-domain`: where an MCP tunnel install stores its domain**

`tunnel-domain` names the domain that a Claude Enterprise MCP tunnel's setup component stored. On Helm it is a key of the `mcp-tunnel` Secret (substitute your install name if it differs), and new pods can't start after its removal until setup passes:

```bash
kubectl -n mcp-tunnel patch secret mcp-tunnel -p '{"data":{"tunnel-domain":null}}'
```

On Docker Compose it is a file under `data/` on the first host:

```bash
sudo rm data/tunnel-domain
```

Remove it when correcting a domain or ID with a setup-issued server certificate, and run setup immediately afterward on either platform. Research preview tunnels need release 3.0.0 or later.